`/mnt/memory/` is where a self-hosted Claude Managed Agents worker (beta) keeps its working copy of a memory store. The store itself, version history included, is hosted by Anthropic. When a session attaches a store, the worker holds the local copy in your sandbox while it serves that session and syncs changes back. On finishing with the session, the worker deletes the copy.